**Making a dashboard run on your connections**

To have colleagues in your organization view a Claude Data dashboard through your connections rather than theirs, first look over everything it displays. Anyone it is shared with will see those results on your access, including people who can't reach the data source. Once satisfied, switch on the live sharing beta, which Team plans enable by default and Enterprise plans do not. The control is on the artifact itself: for every MCP connector listed in the **Sources** menu, choose "Your access."